`configResponse.unsupportedApis` is a property on the response from `zoomSdk.config()` in the Zoom Apps SDK, where `configResponse` is the variable holding that response. It lists the capabilities that the Zoom App requested but that are not available in the current Zoom client version. The zoom-apps-sdk skill of the partner-built Zoom plugin for Claude advises checking it after `config()`, in addition to calling `zoomSdk.getSupportedJsApis()` for the list of supported APIs.

```javascript
const configResponse = await zoomSdk.config({
  capabilities: ['getMeetingContext', 'getUserContext'],
  version: '0.16'
});

console.log(configResponse.unsupportedApis);
```